**Why are the group scopes described as reaching beyond the organization a key is made in?** *Curious about the mechanics. Most other Enterprise Admin API key scopes stay put.*

The reason is where groups live. A Claude Enterprise organization normally sits under a parent organization, and that parent can hold several linked organizations. A group is the property of the parent rather than of any one linked organization, and the linked organizations share it. The two group scopes act on these shared objects: `read:rbac_groups` reads groups and their members, and `write:rbac_groups` creates, renames, and deletes groups and adds or removes their members. A key using either scope is therefore working with something its sibling organizations also use.